`/usage-credits` is the Claude Code command for managing usage credits, which let you continue working after you pass your plan's usage limit. Sign in with your claude.ai subscription through `/login` before you run it. The command isn't offered under API key authentication, and it can also be missing when your organization is unable to turn on usage credits.